Several contractors can run containers on the VM where a theater chain's engineer just installed the link between claude.ai and a seat-map server. A nightly job also copies the whole disk, unencrypted, to a shared drive.

Both habits touch the secrets of the MCP tunnel in Claude Enterprise. In a Docker Compose deployment, the `data/` directory holds the TLS key, the connect token that the tunnel client authenticates with and, unless you use your own server certificate, the key of the certificate authority (CA). Protect the directory with your file-permission and encryption-at-rest controls.

Treat access to Docker as root access, which means reviewing the contractors' rights on that VM. Replace the plain copy with an encrypted backup of `data/`, and renew the backup after each new CA or token so that it matches the running install.